Support on the MCP server's side can't be assumed when you want a Claude Managed Agents agent to call that server as itself, so check the server's documentation first. The agent must also declare the server, you must be allowed to create vaults and credentials in the workspace where the agents run, and your organization must have requested access to the beta. Together these are the starting requirements for workload authorization grants (WAG) on the Claude API.